`daily-production-report`, the morning report skill in the Claude for Manufacturing plugin, lists standard cost per part as an input read from the plant's ERP through a connector. Infor M3, one of the two ERPs the skill reads (Oracle NetSuite is the other), gives no standard cost per part. In that case the skill applies the cost read order recorded in the plant profile. It points to `../../shared/erp-connectors.md` on this gap.